`/v1/compliance/apps/chats/files/*` is the path family for the Claude Compliance API's file endpoints. They take the IDs in a chat message's `files` array and the IDs of project files, `claude_proj_file_...` IDs included. Support for the message's `generated_files` array is partial: `claude_file_...` IDs pass, and `claude_gen_file_...` IDs fail with a 400 `invalid_request_error`:

```text
Invalid claude_file_id format: 'claude_gen_file_01TbR8wAcCeFhJkLnPqStUvX'
```